A logistics company runs a dispatch agent on its own self-hosted Claude Managed Agents server. The agent reads shipment tickets from an MCP server that sits behind the company's OAuth login service. Until now, an engineer has obtained an access token by hand and supplied it to the agent, and the team wants to stop doing that.

Workload authorization grants (WAG) fit this case. They are a beta part of agent identity in self-hosted Claude Managed Agents. With grants, the server gets an OAuth access token for each agent in place of a token that the team supplies, so agents can call MCP servers that an authorization server protects.

The operator lists the login service in the server's settings file under `agent_identity.wag.authorization_servers`. The agent's developer then creates a vault and adds a credential whose `auth` type is `wag`, naming the MCP server in `mcp_server_url`.